The front desk of a logistics company accepts service of a court paper demanding records, and it reaches the deputy general counsel by noon. He has to work out what it is and how wide it reaches. He also owes his boss an update on the notices telling staff to preserve documents.

The `litigation-legal` plugin in Anthropic's Claude for Legal repository has an agent for each job. Subpoena Triage classifies, scopes and plans compliance with a new subpoena. Legal Hold issues, refreshes, releases or reports on legal holds.

```
/litigation-legal:subpoena-triage
/litigation-legal:legal-hold
```

He runs the first on the new subpoena and uses the reporting function of the second for his update. The plan and the report are drafts for his review as the attorney, not legal advice.